`streamIdleTimeout` replaces the Anthropic TypeScript SDK's default of failing a started stream after 5 minutes with no data. It accepts milliseconds, or `null` for no limit, on the client or on a request. Node.js adds a complication: its `fetch` enforces a separate 5-minute limit, which is raised with `bodyTimeout` on an `Agent` from `undici` version 7.

```typescript
import { Agent } from "undici"; // version 7

const client = new Anthropic({
  streamIdleTimeout: 15 * 60 * 1000, // 15 minutes
  fetchOptions: { dispatcher: new Agent({ bodyTimeout: 15 * 60 * 1000 }) } // Node's own limit
});
```